# Policy Drift and the policy-monitor Skill

Anthropic's claude-for-legal GitHub repository contains a plugin called ai-governance-legal, built for in-house AI governance counsel. One of its skills, policy-monitor, exists to keep a company's AI policy current with what the company actually does. The distance that opens between the written policy and approved practice is called policy drift.

The skill's stated rationale is that AI policies drift from practice faster than almost any other policy document. It gives three reasons: the field moves quickly, use cases multiply, and every approved AI impact assessment (AIA) or triage result represents a new commitment that the policy may not have caught up with.

Three illustrations accompany this argument. In the first, an AIA approves a new AI use case with a human-oversight condition. In the second, a vendor AI agreement permits data processing that the policy doesn't mention. In the third, a triage result marks a new category of deployment as conditional and attaches a disclosure requirement. Practice has moved in each case, while the policy text stays unchanged.

The skill catches drift by two routes. One is a weekly sweep of saved AIAs, triage results and vendor reviews. The other is a direct query, in which a user describes a proposed new AI practice and asks what it means for the policy. Whichever route is taken, the output is the same, in the skill's own words: "here's the gap, here's the suggested language."

Gaps found in a sweep fall into two classes. A gap is REQUIRED when the policy misrepresents current practice. A gap is ADVISABLE when the policy is silent on the practice.